# Questions about extensions and connectors in the Claude desktop app

**A colleague sent me a `.mcpb` file. What is it?**
It is a desktop extension, a local Model Context Protocol (MCP) server packaged with MCPB, short for MCP Bundles. It runs on your own device within Claude Desktop. Choose one when Claude should work with local tools and no internet dependency, or when you need a custom integration with an internal tool.

**How do I install it?**
In the Claude desktop app, open **Settings > Desktop app** and select **Manage** beside **Extensions**. Some **Settings** menus have an **Extensions** row, and in that case you select the row instead. Drop the `.mcpb` file on the page, look over the preview that opens, select **Install**, and confirm. The extension joins the list on the **Extensions** page.

**Why can't I find Extensions in settings?**
Your organization may have turned extensions off, which removes **Extensions** from settings. Organizations can also limit the extensions that members are able to install. Installing requires that you're signed in to claude.ai.

**I also added a remote MCP server by URL. Can I switch it off in a chat?**
Yes. In the conversation, click the **+** button, find the connector under **Connectors** or **Plugins**, and use its toggle. If you do this outside a project, the choice carries over: new chats start with the connector off until you turn it back on.